Consider two Claude API requests that both have Claude run a calculation in its sandbox. The first also lists `web_fetch_20260209` among its tools, and the sandbox work costs nothing beyond standard token costs. The second has no web search or web fetch tool, so it is billed at standard code execution pricing. Including `web_search_20260209`, or a later version of either web tool, has the same effect as in the first request. Free code execution there covers directly run code as well as dynamic filtering, which trims web results before they enter the context window.